An email address placed in the path where a member's ID belongs gets a plain 400 from `POST /v1/organizations/users/{user_id}/sign_out`, the Admin API's beta sign-out for Claude Enterprise, because the `id` must start with `user_`. Leaving out the header `anthropic-beta: admin-user-sign-out-2026-10-08` also yields a plain 400, whose message names the value. An ID that matches no member of the organization returns 404, and a key without the `write:members` scope returns 403. When the organization doesn't have the endpoint at all, the 400 carries the code `organization_not_enrolled_in_beta`.